A logistics developer edited the script that Claude uses for freight estimates and pushed it live on a Friday afternoon. A shipment with zero weight crashed the calculation, and he had no record of what the file looked like the day before.

The script belongs to a custom skill, a package of instructions and code that teaches Claude a company workflow. Three design principles from the Claude Cookbook cover his problem. Always test a skill before production deployment. Write scripts that handle edge cases gracefully. Track changes to the skill with Git.

For his freight skill, that means adding a zero-weight case to the `tests/` folder, which holds unit tests for the files in `scripts/`, and making the script return a clear message for that input. He then commits the skill folder to Git and tries the skill with a realistic prompt before releasing it.